**I dropped the `skills-2025-10-02` header from my Claude Skills API calls and `display_title` vanished. What labels an Agent Skill now?**

The label field is `display_name` on requests without that beta header, and its rules differ from the old field's. It can hold up to 255 characters and doesn't have to be unique. If you omit it, the value is derived from the `name` in the Skill's `SKILL.md` file.

Under the `skills-2025-10-02` header, the label is `display_title`, which is limited to 64 characters and must be unique per workspace. Rename the field in your code, and check for any logic that treated the label as a unique key, since `display_name` carries no such guarantee.